**Briefing: what the audit in the 3-statement-model skill covers**

The model-builder plugin in Anthropic's financial-services repository includes the 3-statement-model skill, whose audit of a completed template is divided into categories: currency consistency, balance sheet integrity, cash flow integrity, retained earnings, working capital, debt schedule, equity financing (numbered 6b), NOL schedule (numbered 6c), scenario hierarchy, formula integrity and credit metric thresholds. Five of them are summarized here.

**Currency.** The currency must be identified and documented in Assumptions. All tabs use one symbol and scale, and the units row matches the model's currency.

**Working capital.** Accounts receivable, inventory and accounts payable tie to the balance sheet. The day-count measures DSO, DIO and DPO (days sales, inventory and payables outstanding) are flagged if they fall outside normal ranges.

**Debt.** Total debt, meaning current plus long-term, ties to the balance sheet, and the interest calculation ties to the income statement.

**Net operating loss (NOL).** A newly formed business begins Year 1 with an NOL of zero. An NOL is generated only when earnings before tax (EBT) are below zero, and the balance may never turn negative. Utilization is capped at 80% of EBT, which the skill identifies as the post-2017 federal limitation. The schedule's deferred tax asset ties to the balance sheet, and tax expense is zero whenever taxable income is zero or less.

**Credit.** Metrics are marked Green, Yellow or Red against covenant thresholds, and any red flags are gathered into a summary.